A documentary researcher thinks best when ideas branch out from a central topic, but she does most of her early planning in conversation with Claude and ends up with long paragraphs. She wants to know whether she can work with branching diagrams from inside those conversations.

The Claude marketplace lists a plugin for this called MindMeister. Its one-line description reads: "Build, search, and edit mind maps in Claude." A mind map is the kind of branching visual layout she prefers, and the three verbs cover her needs: making a new map, finding one that already exists, and changing it. The listing is at claude.com/marketplace/plugins/mindmeister and has an "Add to Claude" link, which opens in a new tab. The plugin works through the MindMeister MCP server, which connects her MindMeister workspace to the assistant once she has authorized it.